Sourcegraph's weekly community feedback report is one of two key workflows into which the code intelligence company incorporated Claude, according to Anthropic's case study. In it, Claude processed data from various sources and generated comprehensive reports for the product team. The other workflow was a competitor sentiment dashboard. Anthropic's study names a single model version, Claude 3.5 Sonnet, when discussing the company's plans.